**Three design choices for dependable delegation in Claude Code**

Giving a delegated assistant a structured format for its output, having it report obstacles, and limiting the tools it can access are design choices aimed at reliability. They apply in Claude Code to the isolated assistants that carry out tasks in separate context windows and send summaries back. Structured output formats, obstacle reporting, and limited tool access together describe how a reliable subagent is designed.